**The `Client` constructor in the TypeScript MCP SDK**

`new Client(...)` creates a Model Context Protocol (MCP) client in TypeScript MCP SDK 2.0.0 or higher. The first argument is an object with the client's `name` and `version`. The second argument carries options, such as the version negotiation mode. The TypeScript client tutorial calls it this way:

```typescript
this.mcp = new Client(
  { name: "mcp-client-typescript", version: "1.0.0" },
  { versionNegotiation: { mode: "auto" } },
);
```

Here the name is `mcp-client-typescript` and the version is `1.0.0`.